`maxFetchRequests` in an MCP Inspector catalog entry sets how many HTTP requests are kept in that server's Network log. The default is `1000`, and `0` means unlimited. Two other caps govern a skills verification run: `skillCatalogMaxSkills` is the most skills read (default `256`), and `skillCatalogMaxBytes` is the most bytes read across all skills (default `67108864`, which is 64 MiB). Both skill caps must be positive integers.

```json
{
  "type": "http",
  "url": "https://api.example.com/mcp",
  "maxFetchRequests": 0,
  "skillCatalogMaxSkills": 512,
  "skillCatalogMaxBytes": 134217728
}
```